https://support.claude.com is the place to go when an application has to launch more memory-curation jobs than Claude Managed Agents currently lets it create. Support handles requests for higher limits. Until a higher limit is granted, the default rate limits govern how dreams are created, a condition that holds for the research preview period. Each dream reads one existing memory store and between 1 and 100 sessions, then writes a separate output store.